**`/tmp/cc-socks-<uid>` in Claude Code**

`/tmp/cc-socks-<uid>` is the private per-user directory that Claude Code falls back to on macOS and Linux for a session's inbox socket, the endpoint for cross-session messages. Claude Code uses it after refusing to create the socket in a directory it can't accept, for example one owned by another user. If no directory is acceptable, the session runs without an inbox. Claude Code then shows a notice, `/status` lists `unavailable` and the reason in the `Peer address` row, and the `--debug` log holds the full refusal.